During a technical rehearsal, a stage manager's cue-planning assistant showed "Session ended, please start over" because one attempt to condense the chat produced nothing. The developer had assumed the conversation couldn't go on.

It can. The app uses on-demand compaction, a Claude API beta (header `compact-2026-09-04`) in which the application asks Claude, here `claude-sonnet-5-6`, to summarize the conversation into a `compaction` block. When no summary is produced, the response is a 200 with empty `content`. Whichever `stop_reason` it reports, the application may keep its existing history, send the next turn as usual and request compaction again later.

The failed attempt isn't free, though. The summarization call is still billed and is listed in `usage.iterations`. If no summarization call could be made at all, the usage reported there is zero.